**Does server-side fallback work wherever Claude is hosted, or only in some places?**

*We may change hosting platforms next quarter and I don't want surprises.*

Only two platforms offer it, both in beta: the Claude API and Claude Models on Google Cloud (Anthropic managed). On those, you turn it on with the beta header `server-side-fallback-2026-07-01`, and the API can retry a refused request on another model. A platform that doesn't take the `fallbacks` field rejects the request with a 400 `invalid_request_error`:

```text
fallbacks: Extra inputs are not permitted
```

Use client-side fallback on such a platform. The same message appears when the request has no accepted `server-side-fallback` beta, so check the header before you blame the platform.